Microsoft Foundry (hosted on Azure) supports the browser and computer use SDK toolsets, which are Python and TypeScript classes that connect Claude to a browser or desktop, in beta through the Messages API. Its models are Claude Opus 5.5, Opus 5, Opus 4.8, Sonnet 5.6, Sonnet 5.5, Sonnet 5, and Haiku 5.5. The list has no Fable model, no Mythos model, and no Claude Opus 5.6. That makes it narrower than the list for Microsoft Foundry (hosted on Anthropic), which includes them.